For a live captioned trivia show, a Go developer wrapped the streaming call to Claude in extra error handling, worried that one failing backup model would end the broadcast's answer feed.

The Go SDK's `betafallback.BetaRefusalFallbackMiddleware()`, part of client-side fallback (beta), already covers this on streams, as does the middleware in the other SDKs that have it. After `stop_reason: "refusal"`, it tries the fallback entries in order. If the request to one entry fails, the middleware skips that entry and passes the refusal's credit token on to the following one. When all entries fail, the original refusal is what reaches the application.

So the code needs a branch for a final `stop_reason: "refusal"`, for example a stock line for the host. An error on the very first request still comes back as usual, and non-streaming calls follow different error rules.